A team lead debugging a multi-agent setup in Claude Code can't tell whether a puzzling message to a subagent was written by Claude or by an installed mod. He wants to see each outgoing message as it leaves.

A mod can observe this with the `session.send` event, which fires when a message is about to leave, whether from the SendMessage tool or from a mod. The event carries `e.to` for the recipient, `e.text` for the content, and `e.origin.kind`, which is either `model` or `plugin`. That last field answers his question.

```javascript
on('session.send', async ($, e, next) => {
  $.ui.toast('Outgoing from ' + e.origin.kind + ': ' + e.text)
  return next(e)
})
```

The hook shows a toast notification for each message, and returning `next(e)` passes the message through unchanged. The matching event for arriving messages is `session.receive`.